**Why would the person behind Kindora know anything about how funders pick grantees?**

He used to be on the funder side. Before co-founding Kindora, a grant prospecting platform for nonprofits, Justin Steele spent a decade at a major tech company leading one of its largest philanthropy teams. There he oversaw nearly $700M in total giving across the Americas. Steele says that program officers have specific priorities and only "want to talk to you if you're in my area of interest." Anthropic's Kindora case study adds that broad outreach rarely leads anywhere. Kindora uses Claude to evaluate funder fit the way a program officer would.